Up to 4096 characters of guidance can accompany each memory store attachment on a Claude Managed Agents deployment. That text tells the agent how to use the attached store, and it reaches the agent by being rendered into the system prompt's memory section. The `anthropic_beta_deployments` data source in the Anthropic Terraform provider exposes it, read-only, as the `instructions` attribute of `items.resources.memory_store`.